A podcast network's admin page has "active from" and "active until" date pickers above its table of cloud sessions. Only one of the two maps onto the API.

On the Compliance API's remote session list, `GET /v1/compliance/apps/sessions/remote`, filters on `updated_at` work only together with `order_by=updated_at`. Sending one under another order returns a 400 `invalid_request_error`:

```text
updated_at filters require order_by=updated_at, which takes updated_at.gte and updated_at.gt.
```

Only those two lower bounds exist. The upper bounds `updated_at.lt` and `updated_at.lte` are not available, so "active until" has no parameter to become. The "active from" picker translates like this:

```text
GET /v1/compliance/apps/sessions/remote?order_by=updated_at&updated_at.gte=<RFC 3339 timestamp>
```

The picker should also refuse dates more than 30 days back, because a first-page bound older than that is rejected. This order accepts no other filter except `organization_ids[]`.